`max_tokens` and other request parameters are not frozen once the Claude SDK tool runner (beta) starts its automated tool-calling loop. The runner supports per-turn retries and parameter changes, so a turn that came back truncated can be run again with a higher `max_tokens`. A separate control, `max_iterations`, applies to the loop as a whole and puts a bound on it. Retrying and bounding are SDK helper features that spare you a manual loop.